**Rule of thumb for picking 7500 versus 86400?**

*Writing a template for Anthropic federation issuers across several Entra tenants. What decides the value?*

Look at what each tenant runs, then set the issuer's `max_jwt_lifetime_seconds`, the longest Entra token lifetime it will accept:

- **Only AKS pods on Entra Workload Identity, with default tokens:** `7500` suits their 60- to 90-minute lifetime. Raise it if a tenant token-lifetime policy or Continuous Access Evaluation pushes `exp` minus `iat` past 7,500 seconds.
- **AKS plus managed identity workloads** (VMs, App Service, Functions, Container Apps): use `86400`, which covers both paths.

The larger number has a price. A leaked Entra token can be exchanged for a Claude API access token over a longer period.